Code Review is a Claude Code integration that reviews every pull request automatically. Its purpose is to catch bugs before a human reviewer looks at the change. It is listed as its own integration, distinct from GitHub Actions, which runs Claude in a CI pipeline for PR reviews, issue triage and scheduled maintenance.